**Deny rules that vanish inside a worktree**

Rules such as `Read(./**/dist/**/*)`, which block Claude Code from opening build output, are not picked up inside a worktree if they exist only in `packages/api/.claude/settings.json`. The worktree root becomes the working directory, and the package-level file is left unloaded. Access to sibling packages still works there without `additionalDirectories`. To keep the exclusions in force, duplicate the `permissions.deny` entries in `.claude/settings.json` at the repository root.